A birthday-card verse writer fetches a reply from Claude in one method, caches the object, and reads its fields later when the card is rendered. The developer would rather learn about a malformed reply at fetch time than in the middle of rendering.

By default, the Anthropic Java SDK does no such upfront check. If the Claude API returns a response that doesn't match the expected type, no exception is thrown on arrival. `AnthropicInvalidDataException` appears only if code directly accesses the property, which here means during rendering. Chaining `validate()` onto the call checks right away that the response is completely well-typed:

```java
import com.anthropic.models.messages.Message;
import com.anthropic.models.messages.MessageCreateParams;
import com.anthropic.models.messages.Model;

MessageCreateParams params = MessageCreateParams.builder()
    .maxTokens(1024L)
    .addUserMessage("Write a four-line birthday verse")
    .model(Model.CLAUDE_OPUS_5_6)
    .build();

Message message = client.messages().create(params).validate();
```

Here `client` is an `AnthropicClient`, and the checked `Message` is what goes into the cache.